**Q: My TRES bulk transaction CSV has every column I can think of, yet the upload says they're missing. What is it actually checking?**

Check how the headers are written. According to the `tres-upload-tx-header-validation` skill in the TRES Finance plugin for Claude Code, TRES validates the header row against human-readable display names, which have spaces and title case. It does not validate against snake_case keys, the lowercase underscore-joined style of `asset_identifier`. With the wrong names, the upload fails with this error:

```
Missing required column(s): Year, Month, Day, Time, Organizational Wallet, Participating Wallet, Network, Direction, Financial Action, Asset Identifier, Amount, Fiat Currency, Transaction Hash, Transfer ID, Function Name, Method ID
```

The names in that message are the display names, so a column you labeled `asset_identifier` has to become `Asset Identifier`.